To show Claude's answer in a chat window, an application needs a plain string, yet the Anthropic Python SDK delivers the reply as several possible blocks, each labeled with a `type`. The approach is to walk the blocks, keep those whose type is `"text"`, and take the first one's `text`. An empty string serves as the fallback if none match. Only the first matching block is returned. The blocks are found in `response.content`:

```python
assistant_message = next(
    (b.text for b in response.content if b.type == "text"), ""
)
print(assistant_message)
```